Two people quoting one job to one customer at different prices, several versions of a quote circulating, and nothing on record about what was conceded: these are the outcomes that Anthropic's Claude for Manufacturing plugin attributes to starting a fresh quote each time a customer counters. The plugin regards the problem as purely one of bookkeeping. Its `quote-build` skill therefore has Claude revise the existing quote in place with a change record.